A warehouse supervisor, Gareth, posted in Slack asking for a summary of the week's delayed shipments and forgot to tag anyone. He went back, edited the message to add `@Claude`, and waited. No working indicator appeared.

This is how Claude Tag, Claude working inside a team's Slack channels, treats edits. Editing a message doesn't start a new task or re-address Claude, even when the edit adds `@Claude`. In a thread where Claude is already working, an edit reaches it only as a note showing the text before and after.

Gareth needs to send a new message that contains both the mention and the request:

```
@Claude summarize this week's delayed shipments from this channel.
```

Once that message sends, a working indicator at the bottom of the thread tells him that Claude picked it up.